To change how organizations approach the modernization of legacy code, Anthropic points to a combination of capabilities in one tool. Generating code with AI is one of them. It is paired with a deep understanding of the codebase being worked on and with security that Anthropic calls enterprise-grade. The tool that Anthropic says joins all three is Claude Code.